After you sign in to Claude Code, the file `~/.claude.json` can still hold the account you used before, and on Linux or Windows it can also hold an API key that a Console login created. The remedy is a fresh shell sign-in, using `claude auth login`, or `claude auth login --console` when the account is a Console account. Claude Code flags this situation with the following warning:

```text
Sign in again to take your previous account or API key off the config file.
```